`xhigh` gives Claude extended capability for long-horizon work. As a level of the effort parameter, which sets how many tokens Claude spends, it is aimed at agentic and coding tasks lasting over 30 minutes with token budgets in the millions. Claude 4.7 and later models accept it. Claude Mythos Preview, Claude Opus 4.6 and Claude Sonnet 4.6 do not support `xhigh`.